# Sandbox, host and model: the parts of MCP programmatic tool calling

Programmatic tool calling, also called code mode, is a pattern for Model Context Protocol (MCP) host applications. The model writes a script that calls tools as typed functions instead of issuing tool calls one at a time. An implementation has three components.

**The sandbox** executes the model-generated script in isolation. It has no direct network access, and its single route to the outside world is the set of function stubs that the host generated from the MCP tool schemas.

**The host** is the broker. When the script calls a stub, the call is intercepted and handed to the host, which works out which MCP server owns the tool, executes the call there and passes the result back into the sandbox. Because all external communication goes through this broker, the broker is where authorization and access control are enforced. The host also keeps every API key, authorization token and other credential. Generated code never sees them: it calls a typed function, and the host attaches authentication as it forwards the call to the server.

**The model** receives only what the sandbox hands back, typically the text of `console.log` statements or a final return value.

Suppose a script reads thousands of entries from a logging server and files tickets on a ticketing server. The log data and the ticket creation move between the servers by way of the broker and never enter the model's context. If the script ends by logging one summary line, that line is all the model reads. The model and the client developer therefore have precise control over what occupies the context window.